**A secrets tool manages our MCP tunnel token. Do we still need a new Secret after a leak?**

*A colleague says replacing a leaked connect token on a Helm install of a Claude Enterprise MCP tunnel always means creating a new Kubernetes Secret. Ours is written by a secrets tool, though.*

Your colleague is describing installs where you store the token yourself. When a secrets tool writes the connect token, keep the existing Secret. Have the tool write the new token, and confirm that the Secret holds it. Never write the leaked token back.

Next, restart the pods: change `tunnel.tokenVersion` in your Helm values to any new value and apply the change. Wait until no old pod is left and each new pod is Ready, which on Helm means connected.